The grant-rfp-writer skill, part of Anthropic's small-business plugin in the knowledge-work-plugins repository, keeps a gotchas file of failure modes. One entry warns against bidding on a contract or grant because the dollar figure is attractive and leaving staffing to worry about later. The skill's go/no-go, the review that decides whether to pursue an opportunity at all, makes delivery capacity check 4, ahead of fit and ahead of the odds of winning.